`remote-reporting` is a skill in the Remote.com plugin for Claude that creates and downloads reports via tools, and it is aimed at employers. Its description says to use it when asked about reports, the reporting library, the report builder, payroll reports, exporting report data, or downloads in CSV, XLS or XLSX format.